The Claude Console's **Encryption keys** section sits on the Data retention page, at https://platform.claude.com/data-controls/retention#encryption-keys, and is where Claude Platform customer-managed encryption keys (CMEK) are added. The dropdown menu at the top of that page matters twice. Select **Organization** in it if the section doesn't show. Select a workspace in it when you are ready to attach a key to that workspace, an action that can't be undone.